The NPI Registry connector gives Claude access to the CMS registry of US healthcare providers, which are identified by National Provider Identifier (NPI). An individual Claude user connects it in three steps:

1. Navigate to Settings > Connectors.
2. Find "NPI Registry".
3. Click "Connect".

Organization owners on Team and Enterprise plans follow a different path that starts in Admin settings.